**Q: We already run a SIEM for our other tools. Can we get what people do with Claude in Excel and Outlook into it too?**

Yes. Claude for M365, meaning the Claude add-ins for Excel, PowerPoint, Word, and Outlook, can route its audit trail to an OpenTelemetry (OTEL) collector that your organization operates. The trail includes prompts, tool inputs and outputs, and document references. Because you run the collector, you control retention and encryption, and you can feed the data into a SIEM or an observability platform. The capability is available to Claude Enterprise organizations and to direct-provider deployments on Amazon Bedrock, Google Cloud Vertex AI, Microsoft Foundry, or an LLM gateway.